**Q: 403s and 503s on requests through our self-hosted Agent Proxy. Could it be an org setting and not our network?**

Yes, it could. When an organization's compliance settings block the self-hosted Agent Proxy, requests fail with a 403 or a 503. The proxy, which you run between Claude Code sessions in a self-hosted environment and the services they call, is in public beta and isn't available to organizations with HIPAA enabled, customer-managed encryption keys (CMEK), or FERPA settings, which Claude for Teachers organizations have. Check whether one of those applies to your organization. If your compliance settings are what blocks the proxy, contact your Anthropic account team.